The `.github/actions` directory of the GitHub repository anthropics/claude-plugins-community holds three composite actions for plugin marketplace CI (continuous integration): `validate-plugins`, `bump-plugin-shas` and `scan-plugins`. They work as a system, with each taking one role: gate, maintenance loop and policy layer, in that order. The repository itself is a read-only mirror of the community plugin marketplace for Claude Cowork and Claude Code. Its README marks it as deprecated and warns that it will be archived and then deleted.